**Why a bundled MCP server "needs configuration"**

In Claude Code, the message `Bundled MCP server "<name>" was not started: it needs configuration` can appear on the `/plugin` **Errors** tab. It means that a plugin includes a packaged MCP server (an MCPB file) and that no value has been saved for a setting the server requires, so the server stays stopped. To learn which settings the bundle expects from the user, look in the bundle's own manifest, where they are declared in the `user_config` block.